Filling in `{workspace_id}` for a Claude Rate Limits API request to `/v1/organizations/workspaces/{workspace_id}/rate_limits` takes an ID shaped like `wrkspc_01JwQvzr7rXLA5AGx3HKfFUJ`. A person can find it in the Claude Console under Workspaces (`platform.claude.com/settings/workspaces`). Code can retrieve the organization's IDs from an endpoint, with one catch: the default workspace is in the results only if the request passes `include_default=true`. That endpoint is List Workspaces.